Which apps does the organization have, and what are their latest builds? How are an app's screens and flows laid out? Which device sessions are running right now? A user can get answers to all three questions from Claude by connecting Revyl, a Claude marketplace plugin. The screens and flows come from the map in Revyl Atlas, the team's shared record of app behavior.